**Why the foot of a page comes out at 0.993 instead of 1.0**

A standard-tier Claude model resizes a 1075×1520 scan to 924×1307 and then adds empty rows to reach 924×1316. The page's bottom edge lies at y = 1307. Dividing by 1316 gives about 0.993, and every other y value shrinks by that same factor, whereas dividing by 1307 gives the correct 1.0. The larger height includes padding that holds no content. Any code that normalizes or rescales coordinates from the Claude API should therefore use the resized dimensions and never the padded ones.